Whether you work from the CLI, inside an IDE extension, in the Desktop app, through a non-interactive `claude -p` call, or via the Agent SDK, you can have Claude write a script that coordinates many subagents in one run. That capability is Claude Code's dynamic workflows feature. If you want it turned off, one shared set of disable settings governs every one of those surfaces.